**`client.messages.create`: what a thinking migration edits**

`client.messages.create` in the Anthropic Python SDK sends a request to the Claude API. With extended thinking, its `thinking` argument holds a fixed budget:

```python
response = client.messages.create(
    model="claude-sonnet-4-6",
    max_tokens=16000,
    thinking={"type": "enabled", "budget_tokens": 10000},
    messages=[{"role": "user", "content": prompt}],
)
```

To run adaptive thinking on Claude Sonnet 4.6, keep `model`, `max_tokens` and `messages` as they are and substitute these two arguments for the `thinking` line:

```python
    thinking={"type": "adaptive"},
    output_config={"effort": "high"},
```

After the edit, the effort level controls how deeply the model thinks.